A developer building a store-side agent in Claude Code might discuss merchant operations first and move on to architecture later. With the Claude for commerce plugin installed, the skill for each subject loads as the conversation comes to match it. The same holds for prompt caching, UI as tools, trust and safety, and evals. These subjects make up the six skills carried by the Claude Code plugin for Claude for commerce, Anthropic's open-source shopping and merchant agent blueprint.